An agent for a chess club opens saved game files and runs an analysis script on them. It needs nothing else, but the developer's configuration switches off six unwanted tools one by one, and she worries about missing one.

Claude Managed Agents supports the reverse approach. A bare `{ "type": "agent_toolset_20260401" }` enables all eight built-in tools. Setting `"enabled": false` in `default_config` turns the default off, and each `configs` entry then opts a single tool in:

```json
{
  "tools": [
    {
      "type": "agent_toolset_20260401",
      "default_config": { "enabled": false, "permission_policy": { "type": "auto" } },
      "configs": [
        { "name": "bash", "enabled": true },
        { "name": "read", "enabled": true }
      ]
    }
  ]
}
```

Only `bash` and `read` are enabled here. The `auto` permission policy in `default_config` lets the server evaluate each call; it is not a human checkpoint. If the agent names any other built-in tool, the server denies the call.